**Committed plugin option values to our repo's `.claude/settings.json` under `pluginConfigs`. Claude Code doesn't pick them up. Bug?**

It's deliberate. `pluginConfigs`, the setting that holds non-sensitive answers to a plugin's configuration dialog, has user or managed scope only and is unset by default. Claude Code ignores entries in project settings (`.claude/settings.json`) and in local settings (`.claude/settings.local.json`).

The reason is what happens to the values: Claude Code substitutes them into the plugin's hook, MCP, and LSP configurations, and a cloned repository must not be able to supply them. The places that work are each person's user settings, `~/.claude/settings.json`, and the managed settings that your organization deploys.